**Does an old compaction spoil new thinking?**

It doesn't. Imagine a Claude API conversation compacted early on a model without preserved thinking, then continued on claude-opus-5-5, which generates fresh thinking blocks. The early compaction predates those blocks, so it has no bearing on their validity. Only compactions run afterward matter, and the thinking survives them if they satisfy the kept-thinking conditions (preserved-thinking model, adjacent unedited turns, stable `system` and `tools`). In the compaction beta (`compact-2026-09-04`), such thinking is bound to the compaction block that was already in place.